Every Monday, an advertising operations lead at a news video publisher has to tell the sales team how the ads in front of videos performed last week and where they failed. Assembling that summary by hand takes most of her morning.

The Bitmovin plugin for Claude has a skill aimed at this request. `bitmovin-observability-ad-report` produces a snapshot-style ad operations report for a Bitmovin Analytics license, so it applies to her because her company's playback data sits under such a license. The skill is meant to be used whenever someone asks for things like an "ad ops report", "ad health check", "ad funnel", "weekly ad review" or "VAST error breakdown". Her Monday summary is a "weekly ad review", and asking for it in those words matches the skill's description directly.